A co-working space's booking tool has command-style labels everywhere, such as "send invoices" and "book rooms." Its developer now needs labels for two instruction folders for Claude, one for PDF membership agreements and one for occupancy spreadsheets, and would like to keep that style.

For Agent Skills, three naming styles work in the `name` field. Gerund form (verb + -ing) is the suggested one, and noun phrases and action-oriented names are acceptable alternatives:

| Style | PDF Skill | Spreadsheet Skill |
|---|---|---|
| Gerund (suggested) | `processing-pdfs` | `analyzing-spreadsheets` |
| Noun phrase (acceptable) | `pdf-processing` | `spreadsheet-analysis` |
| Action-oriented (acceptable) | `process-pdfs` | `analyze-spreadsheets` |

The developer can take the action-oriented row, `process-pdfs` and `analyze-spreadsheets`, which matches the existing labels. Both names should come from the same row, because inconsistent patterns within a Skill collection are to be avoided.